**Calling a model that is no longer generally available**

A user who needs an Anthropic model after its general availability has ended can ask for API access to it, although Anthropic supports this only in special cases and only for certain models. Usage is billed at standard API pricing. The application for the External Researcher Access Program, Anthropic's free credit program for safety and alignment researchers, is not the place for this request. Anthropic calls these retired models and takes requests for them on a dedicated form: https://docs.google.com/forms/d/1O2Om9t4CQoLKHQew7XguQYKrPGS8-sCmK42KNXcwn3k/edit.